When replacing an Anthropic OpenTelemetry destination through Terraform, an archived workspace that is still listed in the configuration makes the replacement fail, and deleting its ID from the configuration is what clears the failure. Short of a replacement, such a workspace may remain if it was already listed, though no archived workspace can be newly added. The rule applies to `workspace_ids` under either `workspaces.include` or `workspaces.exclude` in the Anthropic Terraform provider's `anthropic_telemetry_destination` resource.